**Q: As an admin, can I use one Claude Code setting to control skills that come from MCP servers, claude.ai connectors included?**

You need two controls. The Boolean setting `disableDirectMcpSkills`, which works only in managed settings, turns skills from MCP servers on or off for your organization, and it covers every server except claude.ai connectors. Skills from connectors are handled on claude.ai: an Owner uses the **Skills over MCP** switch in **Organization settings > Connectors** at https://claude.ai/admin-settings/connectors. This managed setting turns off skills from the non-connector servers:

```json
{
  "disableDirectMcpSkills": true
}
```